A general counsel suspects that years of hurried amendments left a reseller agreement with loose ends, perhaps an edit to a clause that no longer exists. He wants such problems collected in one place. The amendment-history skill, which belongs to the commercial-legal plugin in Anthropic's claude-for-legal repository, puts a "Watch items" part in its Mode 1 summary of all changes. There Claude is told to flag anything that looks inconsistent. The skill's examples are an amendment modifying a provision that was already deleted, contradictory language between amendments, a party name that changed without a formal assignment, and a provision whose section number shifted across documents. Every flag must include section references. If the fourth amendment edits a clause that the second one removed, the flag points the general counsel to the sections involved.